**Two activity types to watch for session tag edits**

Following every tag edit, such as a revised cost code, on Claude Enterprise remote sessions means reading two activity types in the Claude Compliance API's Activity Feed. For a session in which a chat continues, look for `claude_chat_tags_updated`. For the others, the type is `ccr_session_tags_updated`, which tells you which tag key IDs changed but withholds the keys' text and the values. That second type is also silent when a session joins or leaves a project.